**Paying through a cloud marketplace and linking anyway**

An organization whose Claude API bill goes through a cloud marketplace may, in some cases, get all the way through linking to your OAuth app. That success says nothing about eligibility for Claude Platform OAuth linked billing (beta), which requires the organization to pay Anthropic directly. Because its status is hidden from your side, find out from the customer how the organization pays for Claude API usage. For such an organization, each request that you bill to it is refused with HTTP `403` and the error code `user_profile_not_billable`.